**Is cost tagging for Claude Enterprise limited to projects? As far as I knew, Cowork sessions couldn't carry a cost code at all.**

They can. Chat and session tags label work that happens outside claude.ai projects: ordinary chats, Claude Code sessions and Cowork sessions. Once that work carries a tag, such as a cost code, a Usage and Cost Analytics API report can count it by tag together with your projects.

Two conditions apply. These reports are in beta, available to eligible Claude Enterprise organizations, and the beta header for them is `analytics-usage-cost-2026-08-24`. So the tagging reaches beyond projects, but only for organizations that are eligible for the beta.